A special education co-teacher needs to print only the worksheet for her small group, without the teacher's plan or the other groups' sheets mixed in.

Anthropic's `k12-lesson-differentiation` skill organizes a lesson's Design canvas so that this works. The canvas is divided into canvas pages, and each holds artboards, one for every printed sheet. Claude is told to give each document its own canvas page with a plain name, such as "Teacher plan", "Group A worksheet", "Group B worksheet" or "Group C worksheet". All of a document's artboards stay on its page, and the canvas opens on the first document's page.

The stated reason is that exporting one page's artboards then gives exactly that document. The co-teacher goes to the page named "Group B worksheet", exports its artboards, and has only that worksheet.